`block.cache_control = { type: "ephemeral" }`, assigned in place, enables prompt caching for a tool result in the TypeScript SDK's tool runner (beta) for the Claude API. Fetch the results with `runner.generateToolResponse()` when the stop reason is `"tool_use"`, confirm they exist and that `content` is not a string, and set the field on each `"tool_result"` block. `readChangelog` stands for a tool you defined.

```typescript
const client = new Anthropic();
const runner = client.beta.messages.toolRunner({
  model: "claude-opus-5-6",
  max_tokens: 1024,
  tools: [readChangelog],
  messages: [{ role: "user", content: "Summarize the latest release." }]
});

for await (const message of runner) {
  const toolResultMessage =
    message.stop_reason === "tool_use" ? await runner.generateToolResponse() : null;

  if (toolResultMessage && typeof toolResultMessage.content !== "string") {
    for (const block of toolResultMessage.content) {
      if (block.type === "tool_result") {
        block.cache_control = { type: "ephemeral" };
      }
    }
  }
}
```